Leila leads a small backend team and wants everyone's sandboxed Claude Code commands to follow similar network rules. She isn't sure whether those rules belong in the repository, on each laptop, or with the IT department.

The `sandbox.network` object, which controls the hosts, ports and sockets sandboxed commands can reach, is accepted in all four settings files:

- User: `~/.claude/settings.json`
- Project: `.claude/settings.json`
- Local: `.claude/settings.local.json`
- Managed: the settings an organization deploys

Leila can therefore place it in the project file. Three sub-keys are exceptions: Claude Code reads `strictAllowlist`, `allowManagedDomainsOnly` and `tlsTerminate` from fewer sources than the object as a whole. Before adding any of those three to a file, she checks that sub-key's own scope. Several other sub-keys, including `allowedDomains`, carry limits in project and local settings.